Serving the chat at http://localhost:3000 by hand takes four steps once `npm install` has run in `managed-agents/roadtrip-planner`:

```bash
ant auth login            # or put ANTHROPIC_API_KEY in .env
cp .env.example .env      # fill in NATIONAL_PARK_SERVICE_API_KEY and WINDY_API_KEY
./agents/setup.sh
npm run dev
```

Anyone who prefers guidance can instead run `claude "walk me through setting this up"`, which follows `skill.md` and handles the remaining work. Both routes install the road trip planner quickstart, a Claude Managed Agents sample app in Anthropic's `anthropics/claude-quickstarts` repository.